Anthropic's Go SDK is a library that lets Go programs reach the Claude API. Its module path is `github.com/anthropics/anthropic-sdk-go/v2`, and it works with Go 1.25 or later. Although the import path ends in `v2`, the package name is `anthropic`, so identifiers in code read as `anthropic.NewClient` or `anthropic.MessageNewParams`.

```bash
go get github.com/anthropics/anthropic-sdk-go/v2
```

```go
import (
	"github.com/anthropics/anthropic-sdk-go/v2" // imported as anthropic
)
```